Forty rule cards are waiting for Nadia, a business analyst at a freight company, and she wants to judge them quickly from the keyboard.

She is using the rule review deck of the code-modernization plugin for Claude Code, opened with `/modernize-review-pane`. The deck belongs to the early-access live pane, which needs `CLAUDE_CODE_ENABLE_FUNCTION_HOOKS=1`. It responds to digit keys pressed from an empty prompt:

| Key | Action |
|---|---|
| `1` | confirms the rule |
| `2` | marks the rule wrong |
| `3` | sends it to discussion |
| `4` | goes back |
| `5` | skips |
| `6` | shows the cited legacy lines |
| `7` | takes a verdict back |
| `0` | closes the deck |

Unsure about a surcharge rule, Nadia presses `6` to read the old code it cites and then `3` to send it to discussion. When she confirms a card by accident, `4` goes back and `7` removes the verdict. She ends the session with `0`.